**`/teleport` warning for compacted cloud sessions**

`/teleport` and `claude --teleport`, which load a cloud session into a local copy, gained a warning in Claude Code 2.1.311 (October 26, 2026). The warning appears when a compacted cloud session loads from its last compaction. Compaction replaces a conversation with a summary, so the messages that the compaction summarized are not in the local copy.

```bash
claude --teleport
```